Accurate, secure and maintainable code and project artifacts are what one Claude marketplace listing says its plugin helps users create. The users it has in mind are SuiteCloud developers and SuiteApp teams. That plugin is NetSuite SuiteCloud, and the listing's exact wording reads: "It helps SuiteCloud developers and SuiteApp teams create accurate, secure, and maintainable code and project artifacts."